To check whether a planned upgrade from a previous Claude version has a matching guide on Claude Platform, compare the intended model with the ones that Anthropic's migration guides name as the latest. At version 5.6 these are Claude Opus 5.6 and Claude Sonnet 5.6. Version 5.5 is represented by Claude Haiku 5.5. At version 5.2 stand Claude Fable 5.2 and Claude Mythos 5.2, which share a combined guide. That brings the total to five models.